The `mode` field in the params of `elicitation/create` is the only change that Model Context Protocol (MCP) proposal SEP-1036 (created 2025-07-22, Final) makes to form elicitation requests. Setting it to `"form"` marks an in-band request for structured data from the user. This request asks for a GitHub username:

```json
{
  "jsonrpc": "2.0",
  "id": 1,
  "method": "elicitation/create",
  "params": {
    "mode": "form",
    "message": "Please provide your GitHub username",
    "requestedSchema": {
      "type": "object",
      "properties": {
        "name": {
          "type": "string"
        }
      },
      "required": ["name"]
    }
  }
}
```

The current MCP specification is authoritative for later changes.